**`IncreaseRequests.Deny` in the Anthropic Go SDK (beta)**

`client.Beta.Organization.SpendLimits.IncreaseRequests.Deny` denies a spend limit increase request for an organization. Its arguments are a context, the `spendLimitIncreaseRequestID` string, and an `anthropic.BetaOrganizationSpendLimitIncreaseRequestDenyParams` body. This beta method of the Anthropic Go SDK posts to /v1/organizations/spend_limit_increase_requests/{spend_limit_increase_request_id}/deny and returns `(*anthropic.BetaSpendLimitIncreaseRequest, error)`, the same types that `IncreaseRequests.Get` returns.

```go
var body anthropic.BetaOrganizationSpendLimitIncreaseRequestDenyParams
req, err := client.Beta.Organization.SpendLimits.IncreaseRequests.Deny(
	ctx, spendLimitIncreaseRequestID, body,
)
```